Searching segments, listing the values of segment fields and discovering a filter schema each have a matching tool name in one customer feedback plugin in the Claude marketplace. Those names are `search_segments`, `list_segment_field_values` and `discover_filter_schema`, and they appear one after another, in that order, in the tool list of the Unwrap plugin.